The `data` field of a resource-not-found error in the Model Context Protocol (MCP) tells the client which resource was missing. SEP-2164, the Final MCP proposal created on 2026-01-28, says that this field SHOULD include the `uri` that was not found. It sits inside the JSON-RPC `error` object, next to the code `-32602` (Invalid Params):

```json
"error": {
  "code": -32602,
  "message": "Resource not found",
  "data": {
    "uri": "file:///nonexistent.txt"
  }
}
```

The current MCP specification and its changelog are authoritative for anything changed after finalization.